**How can I tell when to remove the blinking cursor from a live reply in Claude Managed Agents?**

Watch for two events. In Claude Managed Agents (beta), a preview is the temporary text built from `event_delta` events while the model generates. It normally ends when the buffered event with the matching `id` arrives, such as the complete `agent.message`. At that point, render the buffered content and remove the cursor.

The second signal is `span.model_request_end`. If the turn hits an error or is interrupted, the buffered event might never be delivered, but `span.model_request_end` still is. When you see it, close every preview that hasn't been reconciled with its buffered event, since no more deltas will come for it. A handler that listens only for `agent.message` can leave the cursor blinking after a failed turn.